# Code review: labeling export records from the Compliance API

This Python helper labels data export activities parsed from the JSON response of GET `/v1/compliance/activities`, the activity feed of Anthropic's Compliance API.

```python
def label(activity):
    data_set = activity["export_type"]
    if activity["scope"] == "organization":
        return f"{data_set}: whole organization"
    return f"{data_set}: member only"
```

**Direct indexing fails on valid records.** Both fields are optional on `org_data_export_started`, `org_data_export_completed` and `org_data_export_accessed`. `export_type` may be `"conversations"`, `"workbench"`, `"unspecified"` or null, and completed or accessed records that predate the field omit it. On those two types it identifies the data set exported or downloaded.

**The `"organization"` test covers one activity type at most.** Only `org_data_export_started` lists `"organization"` among its `scope` values, next to `"member_own_data"` and `"unspecified"`. The completed and accessed types list just `"member_own_data"` and `"unspecified"`.

**The fallback is backwards.** On started and accessed records, the positive signal for an export limited to the requesting member's own data is `scope` equal to `member_own_data`. The field is absent on every other export and on records older than the field, so "member only" is the wrong label for anything else.

The revision reads both fields safely and tests for the value that has a defined meaning:

```python
def label(activity):
    data_set = activity.get("export_type") or "not recorded"
    if activity.get("scope") == "member_own_data":
        return f"{data_set}: requesting member's own data"
    return f"{data_set}: not marked as member-only"
```

The last label stays cautious because an absent `scope` cannot distinguish a broader export from an old record.